**We've got a 7 GB export we'd love Claude to crunch in one go with the code execution tool. Is there room for something that size?**

Not in one piece. The container behind the Claude API's code execution tool has 5 GiB of workspace storage, which is smaller than your export, and its memory is capped at 5 GiB of RAM. Processing happens on 1 CPU. Trimming or splitting the data before Claude works on it keeps the job inside those limits.

For the rest of your planning, the container is Linux-based, uses the x86_64 (AMD64) architecture, and runs Python 3.11. Time is bounded as well: a tool call that runs past the maximum execution time comes back with an `execution_time_exceeded` error.